**Fixing the Cowork connected-folders refusal for an artifact file**

The refusal that begins `Reading a local file from outside this session's connected folders, or through a link` usually needs nothing from you. It occurs in Cowork sessions on your machine in the Claude Desktop app, and its text tells Claude to use a plain file inside the connected folders instead. If the artifact needs that exact file, copy it into one of the session's connected folders as a regular file, not a symlink, and ask Claude again.